**Q: I'm cancelling Claude Pro and still have a leftover usage credit balance. I get that money back automatically, yes?**

No. Purchases of usage credits, the balance that paid Claude subscribers buy to work past their plan limits, are non-refundable, and that holds if you cancel your subscription or delete your account. Credits you've already used are never refunded. Exceptions apply where local law requires them or in cases of fraud. A few specific account changes also trigger a refund of credits bought directly from Anthropic: upgrading to Team in place, moving your personal account to an organization, closing it with Start fresh, or the account closing at a domain claim deadline. Ordinary cancellation isn't among them.